**Are any betas allowed to differ between a refused request and its fallback credit retry?**

Yes, three groups are exempt. Fallback credit (beta) redeems a refusal's token only when the retry on another Claude model sends the same betas, apart from these:

- The `server-side-fallback` and `fallback-credit` betas can differ, though the retry needs one of them.
- `fast-mode-2026-02-01` is exempt on the Claude API. On Claude Models on Google Cloud (Google managed), the retry must leave it out.
- `thinking-binding-controls-2026-08-01` is exempt everywhere except Claude Models on Google Cloud (Google managed) and Amazon Bedrock.

Every other beta should be present on both requests or absent from both.